The start command for the MCP tunnels quickstart stack on Claude Platform (research preview) is identical on macOS, Linux and Windows PowerShell:

```bash
docker compose up -d
```

Run from the `mcp-tunnel` directory that holds `docker-compose.yaml`, it launches the proxy (`mcp-proxy`), `cloudflared` and the sample MCP server (`hello-mcp`). Startup takes a few seconds. A log check run immediately afterward can therefore return nothing, in which case the check should be run again.